**Progressive disclosure in Claude Skills**

Progressive disclosure is the loading scheme used by Claude Skills, which are folders of instructions, scripts and resources. As Anthropic's "Skills explained" guide of March 5, 2026 describes it, there are three stages. Claude begins by scanning Skill metadata, meaning descriptions and summaries, to spot relevant matches. A matching Skill then has its full instructions loaded. Executable code or reference files bundled with the Skill load last, and only when needed. Anthropic says this architecture allows many Skills to be available without overwhelming Claude's context window.